**Q: I want to see whether my own setup can match Claude's published agentic search scores. Is there an example that does this on the plain Messages API?**

Yes. The Claude Cookbook has a recipe from June 2026 called "Reproduce Claude's agentic search benchmark scores in the Messages API." It builds a harness on the Messages API that reproduces the published scores for two benchmarks, DeepSearchQA and BrowseComp.

The harness relies on three features: programmatic tool calling, in which Claude writes code that calls tools from the code execution environment, server-side compaction, and task budgets. Mengting Li wrote the recipe, and the Cookbook files it under Evals and Tools, so look in those categories at platform.claude.com/cookbook.